**Diagnosing `401` `Authentication failed` from a federation exchange**

A Workload Identity Federation exchange at the Claude API token endpoint, `https://api.anthropic.com/v1/oauth/token`, may come back as a `401` `authentication_error` whose message reads `Authentication failed`. The response is opaque, so the cause has to be looked up elsewhere. For an AWS workload submitting an STS token, the deny reason appears in the Claude Console on the authentication history page: `platform.claude.com/keys/workload-identity?tab=history`.